**Can I revive a `terminated` session in Claude Managed Agents? And does that status mean something crashed?**

You can't revive it, and it doesn't necessarily mean a crash. In Claude Managed Agents, `terminated` marks a session that has ended in an irreversible, unusable state. Two different paths lead there: the session completed, or it hit an unrecoverable error. The status value is identical in both cases, so `terminated` alone tells you only that the session is over. To learn which outcome you got, fetch the session by its ID and inspect it before you report success or raise an alert. This differs from `idle`, where the agent is awaiting input and a new event can set it `running` again.